**Q: What has to be on the first page of a report built with the initiating-coverage skill?**

Page 1 is the Investment Summary, and Task 5 (Report Assembly) of the initiating-coverage skill, in the equity-research plugin of anthropics/financial-services, calls it the most important page of the report. Seven elements are required:

1. An "INITIATING COVERAGE" header, not "Company Update".
2. A thesis-focused title, such as "AI Platform Leader Positioned for 40% CAGR".
3. A rating box.
4. Research analyst information with credentials.
5. A stock price performance chart, placed as Figure 1.
6. Three to four detailed investment bullets.
7. A financial summary table.